**Keys that Claude Code's keybindings file cannot take over**

Claude Code reads custom shortcuts from `~/.claude/keybindings.json`, but seven keys are reserved and cannot be rebound there.

Two of them are hardcoded. Ctrl+C always interrupts or cancels, and Ctrl+D always exits.

Three more reach Claude Code as a different key. Ctrl+M arrives as Enter, Ctrl+[ arrives as Escape, and Ctrl+I arrives as Tab. For Ctrl+[, terminals that use the Kitty keyboard protocol need Claude Code v2.1.242 or later for the key to be received as Escape.

Ctrl+H is reserved because it sends the ASCII backspace byte. On Windows, the way Claude Code interprets Ctrl+H depends on two things: the terminal in use and the `CLAUDE_CODE_BS_AS_CTRL_BACKSPACE` environment variable.

The seventh key is Caps Lock, which is not delivered to terminal applications at all.

A separate group of three shortcuts is not on the reserved list but may conflict with software around Claude Code, such as a terminal multiplexer:

| Shortcut | What else claims it |
| :- | :- |
| Ctrl+B | tmux uses it as its prefix; press it twice to send it through |
| Ctrl+A | GNU screen uses it as its prefix |
| Ctrl+Z | Unix process suspend (SIGTSTP) |

The two groups differ in where the limit comes from. A reserved key cannot be rebound in any setup. A conflicting key competes with the environment, so whether Ctrl+B or Ctrl+A causes trouble depends on whether tmux or GNU screen is running.